Word that `output_format` is deprecated sent the developer of a gym class scheduler to block out an afternoon for rewrites. Her Python code describes each booking with a Pydantic model:

```python
from pydantic import BaseModel

class Booking(BaseModel):
    member: str
    class_name: str
```

She passes it as `output_format=Booking` to the Anthropic Python SDK's `parse()`, and to `stream()` on one screen.

None of that needs to change. The deprecation concerns the Claude API's own `output_format` request field, replaced for structured outputs by `output_config.format`. When the Python SDK receives a Pydantic model as `output_format` in `parse()` or `stream()`, it sends the model to the API as `output_config`, so no beta header is needed either.

What deserves a search is any raw schema dictionary. From Python SDK v1.0 onward, `output_format={...}` raises a `TypeError` and has to move to `output_config`.